**I thought plugin skills were fixed, take it or leave it. Can I make /performance-report follow my own standards?**

They aren't fixed. In Claude Cowork, a plugin skill such as the Marketing plugin's `/performance-report` is a starting point. You can customize it with your own practices and expertise, or you can save work you've just completed as a skill of your own. After finishing a task you're happy with, send a prompt like this:

```
Make what we've done in this task so far into a skill, or edit the /performance-report skill with my feedback.
```

It takes a few minutes of conversation, and from then on the skill runs with your standards.